**Q: A colleague told me the NetSuite plugin in the Claude marketplace lists tools for creating and updating records, and isn't limited to fetching them. Did she get that right?**

She did, going by the tool names. The NetSuite listing in the Claude marketplace includes four record tools:

```
ns_createRecord
ns_getRecord
ns_updateRecord
ns_getRecordTypeMetadata
```

Two of the four carry "create" and "update" in their names: `ns_createRecord` and `ns_updateRecord`. The remaining two are named as "get" tools, with `ns_getRecord` referring to a record and `ns_getRecordTypeMetadata` referring to the metadata of a record type. These four sit among the 17 tools on the listing, which connects Claude to NetSuite data for analysis and insights.